To hold spending down, a developer gave a website-building agent a tight limit on output length for each Claude API request. Now many coding tasks go unsolved, and the developer hesitates to loosen the limit for fear of a larger bill.

The limit is the `max_tokens` parameter, and Anthropic treats raising it as a way to gain quality. It is not a saving. With `max_tokens` at 64,000, cost per solved task did not rise, and latency was neutral. On one coding benchmark the share of tasks solved rose by up to 57 points. On another benchmark there was no gain at all.

Since the result varied by benchmark, the developer should run a sample of real site-building tasks at the current cap and again with `max_tokens` set to 64,000, then compare pass rate and cost per solved task.